**Some thinking blocks come back with empty text. My serializer omits empty values. Harmless?**

No, and it fails in two different ways. Preserved thinking on the Claude API runs a chain check over the sequence of replayed `thinking` blocks. If the serializer skips an empty block entirely, that chain can break with `predecessor_missing` or `predecessor_reordered`. If it keeps the block but omits the empty `thinking` field, you get a 400 instead.

While auditing, check the other common causes of those two kinds:

- filters on `type == "thinking"`
- serializers that drop block types they don't recognize
- a hand-rolled stream parser that loses the `signature_delta`
- strip-and-retry logic that keeps no record of what it stripped